**Incoming and outgoing session events have separate Rust types**

Traffic in a Claude Managed Agents session (beta) runs both ways, and the Rust SDK types each direction differently. Code that matches on streamed events needs `BetaManagedAgentsStreamSessionEvents`, while code that builds events to send needs `BetaManagedAgentsEventParams` and `EventSendParams`. All of them come from `anthropic::types::beta::sessions::events`, and short aliases keep a long `match` readable:

```rust
use anthropic::types::beta::sessions::events::{
    BetaManagedAgentsAgentEvaluatedPermission as Permission,
    BetaManagedAgentsAgentMessageContentBlock as Block,
    BetaManagedAgentsEventParams as UserEvent,
    BetaManagedAgentsStreamSessionEvents as Event,
    BetaManagedAgentsUserToolConfirmationResult as Decision, EventSendParams,
};
```